**Waiting for complete input in a Node.js Claude Code status line**

Session data reaches a Node.js status line script for Claude Code in chunks, through events, so parsing waits until the input is complete. The script accumulates the pieces in a string, then parses that string once the stream finishes. Null fields get a safe default through an expression like `data.context_window?.used_percentage || 0`. Accumulation belongs in the `data` event handler of `process.stdin`, and `JSON.parse(input)` belongs in its `end` handler.

```javascript
let input = '';
process.stdin.on('data', chunk => input += chunk);
process.stdin.on('end', () => {
    const data = JSON.parse(input);
    console.log(data.context_window?.used_percentage || 0);
});
```